A developer building a status panel for an agent wants to show, at startup, which model is active and which MCP servers are present. With the Claude Agent SDK for Python he has been digging through the first system message's `data` by guessing key names.

Version 0.2.166 of the SDK fully typed that init system message payload with a TypedDict called `SystemInitData`. It came with nested types `SystemInitMcpServer`, `SystemInitPlugin` and `SystemInitPluginError`, plus the literals `FastModeState` and `FastModeDisabledReason`. To get typed access, he casts the message's data:

```python
from typing import cast

init = cast(SystemInitData, msg.data)
model = init["model"]
servers = init["mcp_servers"]
capabilities = init["capabilities"]
```

Here `msg` is the init system message. After the cast, fields such as `capabilities`, `model` and `mcp_servers` carry known types, so his panel code no longer rests on guessed keys.